Farah's mobile team has finished testing, and she wants the release job's keyless Claude API access moved from the staging workspace to the production one.

The access is granted by a federation rule, which mints workspace-scoped OAuth tokens for an external OIDC identity. In the Claude API's beta Update Federation Rule endpoint, the `workspace_id` body parameter replaces the rule's existing single workspace enablement, and the previous one is removed. After this call, made with an `org:admin` OAuth token, the rule no longer covers staging:

```bash
curl https://api.anthropic.com/v1/organizations/federation_rules/$FEDERATION_RULE_ID \
    -H 'Content-Type: application/json' \
    -H 'anthropic-version: 2026-10-21' \
    -H "Authorization: Bearer $OAUTH_TOKEN" \
    -d '{"workspace_id": "YOUR_WORKSPACE_ID"}'
```

The workspace must exist in her organization. If the rule were enabled for more than one workspace, `workspace_id` would be rejected with 400, and she would use the `/federation_rules/{federation_rule_id}/workspaces` sub-resource instead.